Path C1 of `rfq-to-quote`, the unverified STEP import route in the Claude for Manufacturing plugin, works with a file that carries bodies and no feature history. Holes and pockets are therefore recognised from faces, and each one counts as a reading to confirm at Gate 3. The path reads no tolerances from the STEP file. Every tolerance comes from a drawing or from the customer's text, or else goes on the `unreadables` list.